An operations engineer at a call-analytics startup wants her Zoom event connection to stay up through quiet stretches, and she wants a log line proving that it is still alive.

The Zoom plugin's WebSocket guide, in Anthropic's knowledge-work-plugins repository, answers with a heartbeat, a periodic ping over the socket. The heartbeat starts on the `open` event and calls `ws.ping()` every 30 seconds, only when `readyState === WebSocket.OPEN`. A `pong` event confirms that the connection is alive, and the `close` event clears the interval through `stopHeartbeat()`.

```javascript
startHeartbeat() {
  // Ping every 30 seconds
  this.pingInterval = setInterval(() => {
    if (this.ws && this.ws.readyState === WebSocket.OPEN) {
      this.ws.ping();
      console.log('Ping sent');
    }
  }, 30000);
}

stopHeartbeat() {
  if (this.pingInterval) {
    clearInterval(this.pingInterval);
    this.pingInterval = null;
  }
}

connect(url) {
  this.ws = new WebSocket(url);
  
  this.ws.on('open', () => {
    console.log('Connected');
    this.startHeartbeat();
  });
  
  this.ws.on('pong', () => {
    console.log('Pong received - connection alive');
  });
  
  this.ws.on('close', () => {
    this.stopHeartbeat();
  });
}
```

The guide recommends keep-alive because Zoom's connection timeout varies.